**Briefing: the Snapchat Ads by Markifact plugin**

Snapchat Ads by Markifact is a plugin listed in the Claude marketplace. Its stated purpose covers three activities carried out in Claude: creating Snapchat Ads, managing them and reporting on them. The listing attributes this work to Markifact's Snapchat Ads MCP, and the capabilities described below are Markifact's own claims.

**Creating.** According to Markifact, the Snapchat Ads MCP builds campaigns, ad squads and ads. Four ad formats are named: image, video, story and collection.

**Managing.** Markifact says that the same MCP handles three further parts of Snapchat advertising, namely budgets, audiences and lead forms.

**Reporting.** The third activity receives the shortest description in Markifact's listing, which says that the MCP pulls reports.

**The condition on changes.** Markifact attaches one rule to this work, worded in the listing as "Every change waits for your approval." The word "every" makes the rule general rather than tied to one kind of task. A new campaign, ad squad or story ad is held until the user approves it, and so is an adjustment to a budget, an audience or a lead form. By Markifact's account, then, the Snapchat Ads MCP does the building and managing, while the person using the plugin in Claude approves each change before it goes ahead.